**Q: I was going to label our second identity provider with an internal nickname, since only logged-in staff will ever see it in Claude. Right?**

Identity provider names are public with split domains, the feature that routes one domain through several identity providers. When users at a domain can choose between two or more at Claude sign-in, anyone who knows the domain can see their names, even without an account. Pick a name users will recognize, such as "Okta (US)".

There's a second exposure to know about. With "Only people in its SCIM directory" on, anyone can tell whether an email address belongs to that directory by typing it on the sign-in page. Split domains are in beta for parent organizations enrolled in centralized management, on Enterprise plans and Claude Platform.